The `<kb_entry>` element is part of a fixed response format that asks Claude to name the knowledge base entry behind its answer. It pairs with retrieval grounding, in which Claude answers from entries supplied in the prompt. The sample reply in Anthropic's IT support example fills it with an ID and title, such as "1: Reset Active Directory password".

```xml
<response>
  <kb_entry>Knowledge base entry used</kb_entry>
  <answer>Your response</answer>
</response>
```